Viktor divided passing tests by all tests in the Model Context Protocol (MCP) conformance suite and got a figure below the threshold his SDK was aiming for. A co-maintainer suspected the denominator was wrong.

For the MCP SDK tiers, pass rates are calculated against applicable required tests only. Viktor should count tests for the specification version his SDK targets, then leave out:

- tests marked as pending or skipped
- tests for experimental features
- legacy backward-compatibility tests, unless the SDK claims legacy support
- tests labeled `disputed` in the conformance repository, until the dispute is resolved

His SDK makes no claim of legacy support, so the legacy tests drop out. The `disputed` exclusion lasts only while the dispute is open. The recalculated rate is the one to compare with 100% for Tier 1 or 80% for Tier 2.